**Q: I'm writing notes that mention the word "ultrathink", and I don't want Claude Code treating it as a keyword. Can that be switched off?**

It can, on Claude Code v2.1.316 or later. The environment variable `CLAUDE_CODE_DISABLE_ULTRATHINK`, set to `1`, turns the `ultrathink` keyword off.

On macOS, Linux or WSL:

```bash
export CLAUDE_CODE_DISABLE_ULTRATHINK=1
claude
```

In Windows PowerShell:

```powershell
$env:CLAUDE_CODE_DISABLE_ULTRATHINK = "1"
claude
```

The assignment prints nothing on success. To confirm it took, run `echo $CLAUDE_CODE_DISABLE_ULTRATHINK` in the same shell, or `echo $env:CLAUDE_CODE_DISABLE_ULTRATHINK` in PowerShell.